**What keeps my Claude Code background sessions alive after I close the terminal? Do I have to start some service and log in to it separately?**

The supervisor does that, and you neither launch it by hand nor log in again. It's a background service that runs your background sessions, each in a Claude Code process of its own, so work continues once agent view or the terminal is closed.

Claude Code starts the supervisor the first time you background a session or open agent view, the research-preview screen behind `claude agents`. The supervisor and the sessions under it authenticate with the stored credentials that your interactive sessions already use.